**Worked example: from a question to a draft dashboard with Sisense MCP**

Suppose an analyst has connected Claude to Sisense through Sisense MCP, the Sisense connector in the Claude marketplace, and wants to study sales.

The analyst begins by asking which data sources are available. The connector can discover the sources that the analyst's account is able to access. Next the analyst asks about one model, and the connector allows an inspection of its tables, its fields and the way they join.

With the layout understood, the analyst types an ordinary sentence: "What were sales by region?" Sisense builds the query, runs it and returns the numbers. The analyst asks for a chart of the result and then refines it over several turns, adding a filter, switching the chart type and breaking the metric down a different way. Every turn builds on the one before it.

The chart that appears in the conversation is a live Sisense visualization. It is drawn by the same engine that powers Sisense dashboards, so the analyst can explore it instead of looking at a static image.

Finally, the analyst gathers the charts from the chat into a dashboard, filters it and adds an AI summary. Opening an existing dashboard is also possible. Dashboards handled this way are drafts that stay in the chat and are never saved to Sisense.

Among the connector's tools are `getDataSources`, `getDataSourceFields`, `getDataPreview`, `buildQuery`, `loadSkill` and `listPulses`, alongside separate groups of tools for widgets and dashboards.